**I've got a long paper and all I want is a summary of it. Should I load it through Anthropic's PDF Viewer plugin first so Claude can read it?**

For a summary, skip the plugin. The README of the PDF Viewer plugin, in the anthropics/knowledge-work-plugins repository, advises against using it when you only want Claude to summarize a PDF or extract its text. Its reason is that Claude can read PDF files natively, and that route is faster for pure ingestion, meaning simply taking in the content. The plugin is meant for interactive, visual workflows: cases where you want to see the document, mark it up and download an annotated copy.